Similar features, architecture and UI patterns are separate angles on an existing codebase, and Anthropic's Feature Development Plugin divides such angles among several agents working at the same time. It starts 2-3 of them in parallel, each with its own aspect, so that relevant code and patterns become understood. These are the `code-explorer` agents, launched in Phase 2 (Codebase Exploration) of the `/feature-dev` workflow.